**How do I find out that the MCP allowlist I deployed isn't the one Claude Code is enforcing?**

Run `/status` inside Claude Code, or run `claude doctor`. When an admin source sets `allowManagedMcpServersOnly` or an `allowedMcpServers` list and that value is not the one in force, both commands name the source and the key.

This comes up when a machine receives more than one admin source: remote settings, an MDM or OS-level policy, or managed settings files. While the `allowManagedMcpServersOnly` lock is on, the managed `allowedMcpServers` list comes from the highest-ranked admin source that sets one. A list in your `managed-settings.json` therefore loses to a list in the MDM policy, and the output points you to the file and the key.